**Accepting only one exact `marketplace.json`**

To make Claude Desktop on 3P reject every copy of an HTTPS-hosted plugin catalog except an approved one, an administrator computes the hex SHA-256 of `marketplace.json` and records it in the marketplace entry. A file whose digest differs from the recorded value is refused. This works for entries with `"source": "url"`, and the field that stores the digest is `manifestSha256`.